**If I declare an output schema on an MCP tool, who is responsible for enforcing it?**

Both sides have a role, at different strengths. A tool in the Model Context Protocol (MCP) specification version 2026-07-28 may provide an `outputSchema`, a JSON Schema used to validate its structured results, meaning the value in `structuredContent`. Providing one is optional. Once it exists, the server MUST provide structured results that conform to it, and clients SHOULD validate structured results against it. If your schema lists `temperature`, `conditions` and `humidity` as required, your server has to include all three in its structured results, whether or not a particular client performs the check.